Opening statistics and an opponent's recent games are fetched by two tools in a chess-coaching app on `claude-sonnet-5-6`. The developer dumps the conversation sent to the Claude Messages API and finds this shape after a turn in which Claude requested both:

```json
[
  {"role": "assistant", "content": [tool_use_1, tool_use_2]},
  {"role": "user", "content": [tool_result_1]},
  {"role": "user", "content": [tool_result_2]}
]
```

Back-to-back user messages with one result apiece are the wrong format, and they reduce parallel tool use, which is Claude calling several tools within one response. The layout that maintains it puts both results in a single user message:

```json
[
  {"role": "assistant", "content": [tool_use_1, tool_use_2]},
  {"role": "user", "content": [tool_result_1, tool_result_2]}
]
```

Here `tool_use_1` and `tool_result_1` stand for full content blocks. Each result points to its call through `tool_use_id`, and result blocks come before any text in that message.